**"The path to an AI-native SDLC" on work spread across repos and tools**

Anthropic's December 2026 article "The path to an AI-native SDLC" advises teams whose work sits in many repos and tools to connect Claude to the systems a change uses before they adjust review. It gives three steps:

1. Take one real change and list each place that has information about it, such as repos, the tracker and design documents.
2. Let Claude query each place under current access rules.
3. Test Claude with questions senior engineers can answer. If an answer is wrong, fix the tool or remove the old document.